Querying, managing and automating retail and online operations in natural language, with no code to write, is the stated purpose of one Claude marketplace plugin for Bling users. The plugin does this by connecting the user's Bling ERP account to Claude. It is named Bling MCP, after the Model Context Protocol, and these claims about what it allows come from its marketplace listing.